Picture a terminal chat client in Rust that shows a reply as it is written and afterward reports how many output tokens were used. The display needs incremental text, while the report needs the complete message. A single streamed request covers both in the Claude API Rust SDK, provided the stream is told to build the final message alongside its events. Chaining `accumulate()` ahead of `.await` does that.

```rust
let mut stream = client.messages().create_stream(params).accumulate().await?;
```

The assembled result is then available from `stream.final_message().await?`.